**Keeping a long conversation cached through meetings**

Farah maintains a large codebase and works in one long Claude Code conversation. She often steps away for a half-hour meeting and wants the conversation to stay cached until she returns.

The setting she needs is `promptCacheTtl`, which chooses how long the prompt cache holds the main conversation. That covers interactive turns, `-p` runs, and Agent SDK turns, together with the helpers Claude Code runs inline with them. The value is `"5m"` for five minutes or `"1h"` for one hour.

```json
{
  "promptCacheTtl": "1h"
}
```

The key can go in user settings (`~/.claude/settings.json`), project settings (`.claude/settings.json`), local settings (`.claude/settings.local.json`), or managed settings that an organization deploys. It requires Claude Code v2.1.242 or later. At one hour, the API bills each cache write at a higher rate than at five minutes.